A time written as `18:05Z` in Claude Code's interface comes from the `"24-hour-utc"` preset: 24-hour UTC with a trailing `Z`, unaffected by any `timeZone` value. Plain clocks come from `"12-hour"` or `"24-hour"`. Built-in formatting, where the turn duration message follows your locale, comes from `"auto"`, which behaves like having no value at all. These four are the presets of the `timeFormat` key, which needs Claude Code v2.1.257 or later. The **Time format** row in `/config` lets you switch among them without editing a file.

```json
{
  "timeFormat": "12-hour"
}
```